An online school wants to copy the service logins that Claude uses from one setup to another. The developer's script reads each stored entry and tries to re-create it, but the tokens and passwords are missing from what it reads.

This is how the Claude Tag API (beta, Claude Enterprise organizations only) returns a Bundle credential. A response carries the fields used to add the credential: `display_name`, `allowed_hosts`, `path_prefixes` and `auth`. Inside `auth`, however, every secret field is omitted. A `bearer` credential comes back without each header's `value`, a `basic` credential without `username` and `password`, and a `gcp_service_account_key` credential without `key`.

The script can take names, hosts, paths and non-secret settings such as `scope` from the response. The secrets have to come from wherever the school keeps its own copies.